# Worked example: reading four MCP sign-in errors in Claude Code

A developer adds four remote MCP servers to Claude Code, each using OAuth, and each sign-in fails differently.

**`tickets`.** Its `url` doesn't parse as a URL, so Claude Code refuses to start OAuth. With no more specific configuration problem to report, `claude mcp login tickets` prints:

```text
Couldn't complete authentication for "tickets": This server's URL is missing or not a valid URL, so sign-in can't start. Fix the URL in its MCP config (or set the environment variable it uses) and try again.
```

**`wiki`.** After the browser step, the `/mcp` server menu shows:

```text
Issuer mismatch in authorization response (RFC 9207): expected "https://auth.example.com", received "https://other.example.com"
```

The developer reads this as follows: the server's OAuth metadata names `https://auth.example.com` as issuer, while the authorization server's redirect carried `https://other.example.com` in its `iss` parameter.

**`builds`.** An OAuth endpoint redirected the request, and Claude Code stopped it:

```text
Stopped an OAuth request: https://auth.example.com redirected it more than 5 times. Ask the owner of https://auth.example.com to fix those redirects.
```

The other form of this message is `Stopped an OAuth request, which can hold secrets: https://auth.example.com redirected it to https://other.example.com. Ask the owner of https://auth.example.com to remove that redirect.`

**`metrics`.** Its URL has a query string, and the error shows `from the MCP SDK for` and a redacted server URL. Claude Code treats a query string, or a long random-looking path segment, as possibly secret and redacts the MCP SDK's sign-in errors before showing or logging them. This server's token endpoint uses HTTPS, so the developer rules out the "Refusing to send credentials to non-https token endpoint" error. A redacted message can be that error only with an `http://` token endpoint outside `localhost`, `*.localhost`, `127.0.0.1`, and `::1`.